A product marketer at a software company wanted to brief her team on new ways to present results, and she needed to know what had just shipped and how finished it was. The Claude changelog entry dated October 8, 2026 answered her question. In it, Anthropic announced that two features, Claude Dashboards and Claude Motion, were available in beta, and it tagged the entry as a feature under Artifacts. Claude Dashboards produces a dashboard that stays current with a user's data. Claude Motion produces an animated explainer built as code that can be edited. In her briefing she wrote down both names, the October 8, 2026 date, the Artifacts label and the beta status, so that colleagues would not mistake either feature for a finished release.